**Q: "MCP connector" keeps coming up in Claude API discussions. What is it, and when did it appear?**

The MCP connector is a Claude Platform feature for connecting to remote MCP servers directly from the Messages API. Anthropic launched it in beta on May 22, 2025.

Two words in that description tell you whether it fits. "Remote" describes the servers it was launched for, and "directly" describes where the connection is made: from the Messages API itself. If you have a remote MCP server and already send your requests through the Messages API, the MCP connector is the feature to look at. It shipped on the same day as Claude Opus 4, Claude Sonnet 4, and the betas of the Files API and the code execution tool.